`workspace_id` in the Anthropic Terraform provider holds the `wrkspc_...` ID of the workspace to manage. An API key that isn't scoped to a workspace acts in the workspace that it names. The provider stops if the credentials are for another workspace. For any other organization-level credential, omit the argument.

```terraform
provider "anthropic" {
  organization_id = "00000000-0000-0000-0000-000000000000"
  workspace_id    = "wrkspc_00000000000000000000000"
}
```